**Q: Zoom gives me both a meeting ID and a UUID. I've been treating them as two formats of the same permanent identifier. Is that fine?**

No, they identify different things and have different lifetimes. As the Zoom Plugin's API Architecture reference explains, a Meeting ID in the Zoom REST API is the numeric identifier for the meeting. It is reusable for recurring meetings, and it expires 30 days after last use.

A UUID is the unique identifier for one specific meeting instance. It never expires, and one is generated for each occurrence of a recurring meeting. A recurring series can therefore reuse a single Meeting ID while every occurrence has its own UUID.